**Our district already has an Anthropic account team. For the Claude for Teachers rollout, our purchasing office wants paperwork, and we may need more than one organization. Should all of that go through the regular support channel?**

Your account contact is an option for both. Districts that work with an Anthropic account team can reach out to their contact for three kinds of needs while setting up Claude for Teachers: procurement paperwork, security reviews, and multi-organization setups. Your purchasing office's request and your question about multiple organizations each fall on that list. This route applies to districts that have an account team, and it is available in addition to Claude Support. Setup questions, such as trouble with an application, can go to Support whether or not a district has an account contact.